An extra lifecycle rule that expires objects makes the Claude Console's **Test setup** fail for an Amazon S3 bucket holding Sealed Safety Data, and so does leaving out a required rule. When you create the bucket with your own tooling for Enterprise Frontier Safeguards (beta) customer-owned storage, its lifecycle rules should be exactly the supplied ones, with none added. Those rules, plus the bucket policy and S3 Inventory configurations that you also reproduce, are found in the CloudFormation template downloaded at the **Create in AWS** step.